Among its next-step rules, the `fto-triage` skill from the ip-legal plugin of Anthropic's claude-for-legal repository addresses an empty result reached without patent database access. If the freedom-to-operate triage identified no patents but had no database to search, the skill states: "Formal search is the next step, not a launch decision." In that situation the triage has seen only the patents the user named or that came up in conversation.